**Capping a session at $10**

Ten dollars is written as `"1000"` when you cap the list cost of a Claude Managed Agents (beta) session. The value is in cents and is passed as a string, not a number. List cost is the token cost at public list rates, and the session pauses once it reaches the cap. In Python, the figure sits under `max_list_cost` in the `budget` argument of `client.beta.sessions.create`.

```python
# client = anthropic.Anthropic(); agent and env already exist
ten_dollars = {"type": "limit", "max_list_cost": {"currency": "USD", "amount": "1000"}}

session = client.beta.sessions.create(
    agent=agent.id,
    environment_id=env.id,
    budget=ten_dollars,
    betas=["managed-agents-2026-04-01"],
)
```